**Q: `-r` in `ant` is short for `--format raw`, isn't it?**

No, `-r` is the short form of `--raw-output`, a separate global flag in the Claude API's `ant` CLI. It prints string results without their surrounding quotes, the way `jq -r` does. It pairs well with `--transform`, which selects a field using a GJSON path, for instance to capture the ID of a new beta agent:

```bash
AGENT_ID=$(ant beta:agents create \
  --name "My Agent" \
  --model '{id: claude-opus-5-6}' \
  --transform id -r)
```

The variable then holds the ID with no quote marks around it. `--format raw` does something else: it prints the raw JSON bytes of the response body without auto-paginating, and on list endpoints it applies `--transform` to the pagination envelope rather than to each item.